A Claude Messages API response can report `stop_reason: "tool_use"` while the calls to run arrived in a previous response of that turn. The condition for this is that the request enabled Resumable Messages, which is in beta and allows one turn to extend over multiple requests. An application using it has to consider the turn's earlier responses too when it looks for client tool calls, meaning calls to tools that its own code runs.